If three speedup ideas are tried on a Claude API project and the second one disappoints, the developer should be able to drop just that one. This works when changes go in one at a time, or each as a separate patch, and stay uncommitted. An unmeasured edit is only a proposal, and no commit or branch switch takes place before the developer has been asked. The claude-api skill builds these habits into `/claude-api latency-optimize`.